After a Friday deploy, costs climbed at an auto-parts catalog chatbot. It uses prompt caching in the Claude API, set with `cache_control`, and the team suspects that requests have stopped hitting the cache. One engineer has been saving request bodies to disk and comparing them by eye.

Cache diagnostics is the Claude Platform feature for this job: finding out why a request missed the prompt cache. It targets the very question the manual comparison is trying to answer. How to use it, and any beta header it needs, is explained on its page:

```bash
curl https://platform.claude.com/docs/en/build-with-claude/cache-diagnostics.md
```

Once the reason for the miss is known, the engineer can compare it with the rules on what invalidates the cache and on concurrent-request timing, found at `https://platform.claude.com/docs/en/build-with-claude/prompt-caching.md`.